**Clearing context or stopping work in a Python Agent SDK chat loop**

A chat interface often needs two controls besides sending messages. One starts over with no earlier context, and the other halts the task in progress. Starting over does not require a new client object: close the existing `ClaudeSDKClient` connection and reopen it, using `disconnect()` followed by `connect()`. Halting the current task is a single call to `interrupt()`.

```python
async def start_fresh(client):
    await client.disconnect()
    await client.connect()  # previous context cleared


async def stop_task(client):
    await client.interrupt()
```